An architecture firm's internal assistant chats about building specs, accepts uploaded drawings and sometimes runs calculations in code. A developer mapping where each piece of data ends up has drawn a single arrow, since everything happens in one zero-retention workspace.

One arrow is too few. The workspace uses Enterprise Frontier Safeguards (EFS), Anthropic's beta Zero Data Retention (ZDR) offering with customer-owned storage. EFS covers Messages API requests in a workspace configured for it, whichever model handles them. It doesn't cover data that Claude Platform features store for their own use, even when the feature runs within a Messages API request. Examples include:

- code execution containers
- Files API uploads
- Batch API results
- Claude Managed Agents sessions

On the map, the chat requests belong under EFS. The uploaded drawings and the calculation containers need separate entries, each checked against that feature's own data retention.